**Decision guide: can a Claude for Manufacturing skill draw this conclusion?**

The skills in Anthropic's Claude for Manufacturing plugin (GitHub repository anthropics/claude-plugins-official) work from a dataset joined out of a plant's existing systems and exports. The plugin's shared file `absent-is-not-zero.md` sets limits on what they may conclude from that data. Three questions capture those limits.

**1. Can the time alignment between the data sources be established?**
It cannot be assumed. One system may log local plant time, another UTC, and a third may be naive, with no zone attached. Two of them can place a single event an hour apart while each is right about its own clock. If alignment cannot be established, the skill refuses to correlate across those sources. The file reasons that a spurious correlation presented confidently is worse than none, "because it closes an investigation."

**2. Does the data window cover the event in question?**
A window is the period that an export or pull spans. When it does not include the event, it is not evidence about the event. The skill must not treat neighbouring data as a stand-in and reason from it as if it were the event itself.

**3. Can the answer be determined at all?**
When something genuinely cannot be determined, the skill says so and stops. In the file's words, "A named gap is useful; a fabricated zero is worse than silence." An invented zero gets acted on, and these outputs go to customers, auditors and quality managers.